Reviewers have left a dozen notes alongside Malik's conference paper, and he wants to read them in order using only the keyboard. He assumes they come after the last paragraph, but in Claude Docs the comments beside the text come right before the text. So he presses Escape to leave the text and then presses Tab until he reaches them. Once focus is on a comment beside the text, Return or Space opens it on a Mac, and Enter or Space opens it on Windows. The Down arrow key takes him to the next comment and the Up arrow key to the previous one, as long as focus is on a comment beside the text.